**`jest --no-watchman` in Claude Code**

The `--no-watchman` flag lets `jest` run under Claude Code's Bash sandboxing, the feature that limits where Claude's shell commands write and which hosts they reach. The flag is needed because `watchman` is incompatible with the sandbox, which makes a plain `jest` run hang or fail. Use this command instead:

```bash
jest --no-watchman
```